**How long does the re-ranking retrieval eval in the cookbook RAG guide take, and how many Claude calls is that?**

In the recorded Level 3 run of the Claude Cookbook's "Retrieval augmented generation" guide (July 2024), the retrieval evaluation covered 100 questions at roughly one question per second. Each question triggered one Claude re-ranking call, in which Claude picked the most relevant candidates from the vector search. Every 10 items the run printed running averages of precision, recall and MRR (Mean Reciprocal Rank):

```
Processed 10/100 items. Current Avg Precision: 0.5000, Avg Recall: 0.8000, Avg MRR: 1.0000
```

That run used Claude 3 Haiku for generation and Claude 3.5 Sonnet as the judge, so expect different scores on current models. Running the evaluations in full may hit rate limits, depending on your usage tier.